**Architecture review minutes: user profiles for the invoice-drafting app**

*Topic.* How the invoice-drafting app should set up user profiles for Enterprise Frontier Safeguards (EFS). The app calls Claude through Claude Platform today, and a second deployment on Claude Platform on AWS has been proposed.

*Item 1: how many profiles.* Mei pointed out that EFS lets a single user profile stand for an entire application when two things are both true: the platform's answer to the question about its end users is No, and the platform itself holds the key and bucket. The group confirmed that both hold for the current deployment. Mei added a restriction that comes with this arrangement: the profile may be used only with that key and bucket.

*Item 2: eligibility work.* Daniel had scheduled time for the eligibility check and the eligibility mark. Both are skipped on the whole-application path, so those tasks were removed from the plan.

*Item 3: the AWS proposal.* Ruth asked whether the same steps could be repeated there. They can't be assumed to apply. The single-profile path is for Claude Platform, and Claude Platform on AWS is treated as a cloud platform. On any cloud platform, the account team has to be asked before a user profile is created.

*Item 4: contacts.* Approval requests for the profile, and any follow-up on them, go to the Anthropic account team. An organization without an account team contacts the Anthropic sales team at https://claude.com/contact-sales instead.

*Actions.*
- Mei follows up with the account team on EFS approval for the Claude Platform profile.
- Ruth raises the AWS deployment with the account team and creates no user profiles there in the meantime.